`target_link_libraries` in the Linux Qt example of the partner-built Zoom plugin (anthropics/knowledge-work-plugins) lists everything the `VideoSDKQtDemo` executable links against. There are four entries: the Qt modules `Qt6::Core` and `Qt6::Widgets`, the ALSA audio libraries through `${ALSA_LIBRARIES}`, and the native Zoom SDK shared library, given as a path under the CMake source directory's `lib` folder.

```cmake
target_link_libraries(VideoSDKQtDemo
    Qt6::Core Qt6::Widgets
    ${ALSA_LIBRARIES}
    ${CMAKE_SOURCE_DIR}/lib/libvideosdk.so
)
```